Three levels of trust can coexist among a Claude Managed Agents agent's built-in tools. File tools such as `read` and `edit` can be left to the server's per-call evaluation, the shell can require a confirmation every time, and the web tools can be unavailable altogether. The first level is the `auto` default, the second an `always_ask` override for `bash`, and the third a pair of disabled entries, all within one `agent_toolset_20260401` object:

```json
{"type": "agent_toolset_20260401", "default_config": {"enabled": true, "permission_policy": {"type": "auto"}}, "configs": [{"name": "bash", "permission_policy": {"type": "always_ask"}}, {"name": "web_fetch", "enabled": false}, {"name": "web_search", "enabled": false}]}
```